**`AZURE_CLIENT_ID`, `AZURE_TENANT_ID` and `AZURE_SUBSCRIPTION_ID`**

`AZURE_CLIENT_ID`, `AZURE_TENANT_ID` and `AZURE_SUBSCRIPTION_ID` are the three repository secrets that the Claude Code GitHub Action setup requires when inference goes through Microsoft Foundry rather than the Claude API.

- `AZURE_CLIENT_ID` holds the client ID of the Microsoft Entra application.
- `AZURE_TENANT_ID` holds your Microsoft Entra tenant ID.
- `AZURE_SUBSCRIPTION_ID` holds your Azure subscription ID.

Add all three in the repository where the action runs. The Entra application is the one with a federated credential that trusts tokens GitHub issues to that repository.